**`Anthropic.Models.Models` params classes (Claude C# SDK)**

`ModelRetrieveParams` and `ModelListParams` in the `Anthropic.Models.Models` namespace configure the non-beta Models calls of the C# SDK. In the release for Claude API version `2026-10-21`, their `Betas` property is removed. Classes with identical names live in `Anthropic.Models.Beta.Models`, and those are what the methods on `client.Beta.Models` accept.

```csharp
// Before
using Anthropic.Models.Models;

var page = await client.Models.List(new ModelListParams { Betas = [beta] });

// After
using Anthropic.Models.Beta.Models;

var page = await client.Beta.Models.List(new ModelListParams { Betas = [beta] });
```